**Failed tag pushes and branch deletions in self-hosted sessions**

Pushing a tag from a session on a Claude Code self-hosted runner fails when Anthropic is serving that session's git, and so does pushing a branch deletion. The same holds for every other non-branch ref. In this setup the session's pushes travel through Anthropic, and only pushes to branches are allowed. The restriction comes from the Anthropic git proxy, also called Anthropic-managed git, an option in self-hosted environments (public beta for Team and Enterprise plans).